**An error-free listing is the go signal**

Listing four resource types at `v1beta1` tells you when the self-hosted Claude Managed Agents sandbox migration may continue:

```bash
kubectl -n cma get sandboxes.v1beta1.agents.x-k8s.io,sandboxclaims.v1beta1.extensions.agents.x-k8s.io,sandboxtemplates.v1beta1.extensions.agents.x-k8s.io,sandboxwarmpools.v1beta1.extensions.agents.x-k8s.io
```

No error means go on right away. A `conversion webhook` error during the first few minutes means run it again. Before the check, a GKE cluster older than 1.36.3-gke.1767000 needs upgrading to that version or a later 1.36 one, a change that can't be reversed to 1.35 and so ends rollback to release 0.16.0 or earlier. Together these actions form step 1 of the move to Agent Sandbox `v1beta1`.